Intending only to see how the page would look, an admin for a live event-ticketing support bot removed its logo and waited for an "are you sure?" prompt. None came, and the removal was already saved.

This is how a live Linked billing app, part of the Claude Platform OAuth beta, behaves when its owner has invoiced billing: Anthropic invoices the organization for API usage, and it buys no prepaid credits. In the Claude Console, uploading a logo or removing one saves the change right then. Clicking **Save changes** stores other edits just as directly. No confirmation appears in either case, and no domain check or Anthropic review comes afterward.

Since venues link their organizations to this app and nothing stands between the action and the save, the admin should decide on the logo, and check every edited field, before acting.